`clear_tool_uses_20250919` has a caching cost that recurs with every clearing event. When this Claude API strategy removes old tool results, cached prompt prefixes are invalidated and cache write costs are incurred. Subsequent requests can then reuse the newly cached prefix. Its `clear_at_least` parameter ensures that each clearing removes a minimum number of tokens, so that enough is cleared to justify the invalidation. Tool result clearing is one of the context editing strategies, which are in beta and need the `context-management-2025-06-27` header.